Looking inside a consultation thread in Claude Managed Agents (beta) gives a second view of the advice, but never the reasoning behind it, because advisor thinking isn't surfaced anywhere. The advisor is the model consulted for mid-turn guidance, available on supported platforms except Amazon Bedrock. If that model returns redacted results, this view shows the placeholder as well. When you list the events of the `anthropic.advisor` thread itself, the advice is recorded as an `agent.thread_message_sent` event.